The Content Studio plugin from TechWolf, listed on the Claude plugin marketplace, includes eight skills. Their names are `analyze-performance`, `brainstorm-linkedin`, `brainstorm-opinion`, `content-studio`, `setup-content-studio`, `write-blog-post`, `write-linkedin-post` and `write-opinion`. Two of them generate ideas, three write or develop content, one analyzes engagement across published posts, one sets up a new studio for a person, and one serves as the plugin's entry point.